The trap check is a step in the `is-this-a-problem` skill of Anthropic's product-legal plugin (anthropics/claude-for-legal). It covers questions that are fine on the surface but carry a twist. When a trap might be present, the skill tells Claude to ask one catch question before answering: "One question, not a checklist." If the reply suggests a real issue, Claude is to flag it for research and route it, and not to pattern-match its way to a legal conclusion from the question alone.